Creating a deal, updating one, or building or reorganizing a pipeline are sales tasks that the ActiveCampaign plugin for Claude assigns to a single component. Stages, deal notes, owner assignment and custom objects are within its reach too, along with deals and pipelines, since it manages the sales CRM (customer relationship management system) inside ActiveCampaign. The component is named `deals-crm`.